**Incident review: the connector that arrived on request 2**

*Summary.* A support agent on Claude Opus 5.5, using the Claude API, failed the preserved-thinking prefix check early in some conversations. That check confirms that the content before a replayed `thinking` block is unchanged since the block was produced.

*Evidence.* Breaks are labeled with a `pattern` word, and each pattern comes with a `kind`. The API's diagnosis header and the `prefix_diff.py` diff script use the same pattern vocabulary, so the team compared the two directly. Two labels appeared:

- `tool_set_changed`, kind `tools_changed`, with the diff line `tools: X added`.
- `system_and_tools_changed`, kind `multiple`, with messages untouched.

*Cause.* An MCP server sometimes finished connecting after the first request, and its tools were appended to `tools` as regular tools. Any addition or removal after the first request produces `tool_set_changed`, whether the trigger is a late plugin, a disconnected provider or a changed permission. In conversations where the system prompt was also regenerated to describe the connector, both sections changed and the second label appeared. A restart or resume that re-derives both sections gives the same label.

*Actions.*

1. Declare the full tool set at the start of the conversation wherever it is known.
2. For a tool that really does arrive late, append its definition with `defer_loading: true`, which is safe while the tool is unreferenced. Announce it with a `tool_addition` block in an appended `role: "system"` message. Never append a regular tool.
3. Store the prompt and tool text as sent, and replay it across restarts and across model switches.

*Limit noted.* Some models, Claude Sonnet 5 among them, do not accept mid-conversation system messages or the `tool_addition` blocks that those messages carry.